**What purpose-built test sets should I put together for a Claude ticket classifier, and what scores do they need?**

Build two. The first is a standardized set of inputs that you run periodically to measure classification consistency, meaning whether similar tickets get classified the same way over time. This is crucial for keeping routing reliable, and the target is a consistency rate of 95 percent or higher. The second is an edge-case set made of unusual or complex tickets, used to measure edge case handling. On those challenging inputs, aim for at least 80 percent routing accuracy. The two numbers measure different things: one is consistency across repeated runs, the other is accuracy on hard tickets.